**Q: I've always treated a zero as a zero. If my Claude app declines a task or the harness kills it, the user got nothing either way, so why split them?**

Because they are different problems, and one averaged eval score hides which you have. A safety refusal isn't a capability failure, and an attempt the harness killed is neither of those. When hill-climbing, record one failure class per attempt:

- refusal
- harness-or-serving error
- timeout
- genuine failure

Then report refusal-zeros separately from capability-zeros. Folding everything into a single rate makes a refusal or a crashed run look like the app lacked the ability to do the task.